**Exit codes `2` and `6` of the MCP Inspector CLI**

Exit code `2` belongs to the `--app-info` probe of the MCP Inspector CLI and means that no MCP App was found on the tool. Exit code `6` belongs to `--strict` and means that the CLI found an error-severity portability problem in a tool's schema. On `tools/list`, `--strict` is the flag that turns the schema portability check into a gate:

```bash
mcp-inspector --cli node build/index.js --method tools/list --strict
```